The Usage and Cost Analytics API, a beta part of Claude Platform, splits an organization's history across two GET endpoints. `/v1/organizations/analytics/usage` reports token and request counts, and `/v1/organizations/analytics/cost` reports USD. With curl, each call has to carry the beta header. The SDKs and the `ant` CLI attach it on their own.

```bash
curl -H "anthropic-beta: analytics-usage-cost-2026-08-24" \
     -H "x-api-key: $ANTHROPIC_API_KEY" \
     "https://api.anthropic.com/v1/organizations/analytics/cost?starting_at=$START"
```

This example authenticates with a Claude Console organization's Admin API key and supplies the required `starting_at`.